**Making Claude Code aware of a local plugin catalog**

A folder such as `my-marketplace`, with its `.claude-plugin/marketplace.json` catalog written, is registered with Claude Code before plugins are installed from it. Registration records the marketplace in your user settings file, which the terminal confirms with `✔ Added marketplace: my-marketplace (declared in user settings)`. You get there by running the `marketplace add` subcommand of `claude plugin` in your shell, passing the folder's path:

```bash
claude plugin marketplace add ./my-marketplace
```